Delegated research in a Claude Managed Agents (beta) multiagent session is the work that a coordinator agent hands to subagents, and it consists mostly of searching, reading and extracting. Such work consumes many input tokens while asking for little hard reasoning, which makes it a fit for a cheaper model. The large model acting as coordinator keeps its tokens for planning, checking and synthesis, and the small model handles the bulk reading.